**Q: We built grant verification for Claude Managed Agents and it works. Now Claude Tag tokens get rejected by the same code. Did we break something?**

A rejection there is expected. Your checks target workload authorization grants, the beta JWTs that Anthropic sends to an OAuth token endpoint on behalf of agents in Claude Managed Agents. Claude Tag issues tokens in a different format, and they don't pass the verification checks written for those grants.

Leave your Managed Agents checks as they are. To accept Claude Tag tokens, follow Claude Tag's own setup, "Connect an authorization server", at `https://claude.com/docs/claude-tag/admins/federated-access/authorization-server`.